Marisol works as an analyst at a regional logistics company and already writes small Plotly Dash apps, which are interactive data apps. She talks through most of her ideas with Claude first, and she wonders whether that same conversation could also get an app built and put online.

The Claude marketplace lists a plugin for this purpose called Plotly Cloud, found at claude.com/marketplace/plugins/plotly-cloud. Its stated job is to build Plotly Dash apps and deploy them to Plotly Cloud from a conversation with Claude. The name covers both the plugin and the place where the apps are deployed. Marisol can open the listing and choose "Add to Claude", which opens in a new tab. The conversation then becomes the place where her Dash app is built and deployed.